Two sessions running at the same time on self-hosted Claude Managed Agents get two separate Kubernetes pods. Something has to pick up work from the server and match each session to a pod, and that job falls to the dispatcher, which asks the server for work by polling. Once a session has its pod, a worker in it executes the shell commands and file operations that the agent requests. To find these components on the cluster, look in the namespace `cma`, where the Helm chart `cma-sandboxes` runs them.